**Q: I need to send Claude requests to our default workspace with an organization-scoped key. Does the default one even have an ID I can find?**

It does, and there are two places to get the value for the `anthropic-workspace-id` header.

The Claude Console is the quicker route. Open the Workspaces page at `platform.claude.com/settings/workspaces` and read the **ID** column; the default workspace is listed there with the rest.

For a script, call List Workspaces in the Admin API. That endpoint leaves the default workspace out unless you pass `include_default=true`, so add that parameter for your case. Don't attach `anthropic-workspace-id` to the List Workspaces call itself, because Admin API requests refuse it.

The value looks like `wrkspc_01AbCdEfGhJkLmNpQrStUvWx`.